The `name` argument (String) is the only required argument of `anthropic_beta_memory_store`, the Anthropic Terraform provider's resource for a memory store, a workspace-scoped container for agent memories. Its value must be 1 to 255 characters long and must not contain control characters. Uniqueness is not demanded: memory store names don't have to be unique in a workspace.

```terraform
resource "anthropic_beta_memory_store" "example_beta_memory_store" {
  name = "team-runbooks"
}
```